`user` and `agent_id` are the two ownership fields on a Compliance API remote session (Claude Enterprise only), and only one of them is populated. A user-owned session has a `user` object containing `id` and `email_address`, with `agent_id` set to `null`. An agent-owned session, for example a Claude Tag session started by a Slack mention, has `user` set to `null` and an `agent_id` with the prefix `cagt_`. The `email_address` is `null` when the owner is no longer a member of an organization that the key can read.